**Where OpenShell denial data and SIEM events come from**

Full OCSF JSON events, suited to SIEM ingestion, exist in an NVIDIA OpenShell sandbox only if `ocsf_json_enabled` is turned on; they go to `/var/log/openshell-ocsf.YYYY-MM-DD.log`. The recent denials returned by `/v1/denials` do not draw on that file. They are read from the shorthand record of sandbox activity at `/var/log/openshell.YYYY-MM-DD.log`. Both files are read-only, and OpenShell's policy advisor guide (v0.1.2) lists them as local logs that complement the policy API when debugging policy behavior.